A startup founder is writing her own desktop-control agent from scratch. Her customers use high-resolution monitors, and she must decide what size of screen image the model should see.

For developers implementing computer use themselves, meaning Claude's ability to control a desktop computer, the README of the Anthropic Computer Use Demo in anthropics/claude-quickstarts recommends XGA resolution, which is 1024x768. For displays with higher resolutions, it advises three steps:

1. Scale the image down to XGA.
2. Let the model interact with this scaled version.
3. Map the coordinates back to the original resolution proportionally.

The README gives its reason for doing this in her own tools: relying on the API's image resizing results in lower model accuracy and slower performance. The demo's `computer` tool implementation demonstrates scaling both images and coordinates.